# Capacity planning: how many repositories fit in a Claude Tag Bundle

A Claude Tag Bundle grants GitHub access through two lists, one for write access and one for read-only access. In the Claude Tag API (beta, Claude Enterprise organizations only, beta header `experimental-claude-tag-2026-10-21`), four ceilings govern how far that access can grow. The API checks them only on an Update Bundle Repositories request that adds an entry, and a request over any of them returns `400` with `repository_limit_exceeded`.

**Entries per list: 1,000.** The count covers distinct entries in the list that you add to. An entry of the form `owner/*` counts once. Take a write access list with 990 entries that needs 15 more. The total of 1,005 is refused. If 40 of the existing entries are `acme` repositories and you replace them with `acme/*`, the total becomes 966.

**GitHub organizations and personal accounts: 32.** The Bundle can hold access in no more than this many.

**Repositories per GitHub organization or personal account: 5,000 and 5,000.** The first figure covers individually named repositories with write access, and the second covers read-only repositories.

Counting what Get Bundle Repositories returns can understate your position against the 32 and 5,000 ceilings. These limits also count access that a read omits, such as access to a personal account's repositories or to a GitHub organization that was disconnected.

A list filled in claude.ai can already be longer than 1,000 entries. The API lets you read that list, send it back, and remove entries from it. Growth is the only constrained operation: an addition succeeds only when the same request brings the list down to 1,000.